Within a single Google Cloud project, the workspaces of Claude Models on Google Cloud (Anthropic managed) organize resources but don't act as an access barrier. They keep resources apart, yet they place no limit on who can read, use or manage them, because IAM (identity and access management) roles are granted on the project and apply to each of its workspaces. Resources that particular people or services must not reach go in a separate project.